An assistant whose instructions are identical for every user, while each chat grows on its own, benefits from two cache points in its Claude Messages API requests. Passing `system` as a list of text blocks provides a block to mark, and a request-level field follows the messages:

```json
{
  "cache_control": { "type": "ephemeral" },
  "system": [{"type": "text", "text": "You are a helpful assistant.", "cache_control": { "type": "ephemeral" }}]
}
```

The inner field is an explicit cache breakpoint and the outer one is automatic caching. Together they fill 2 of the 4 breakpoint slots. The outer field is unavailable on Amazon Bedrock (`bedrock-runtime`), where it returns a 400 error.